The `/claim-chart` skill of Anthropic's litigation-legal plugin defines six mapping labels that apply to both infringement and invalidity charts for patents. `literal` means that the claim language reads on the accused feature or prior-art disclosure. `literal-construction-dependent` means literal under one construction and failing under another. `partial` means that some of the element is present, and `not-found` means that the element is not present. `needs-evidence` means that the available material doesn't tell, and `construction-dependent` means that the result turns on how a disputed term is construed.